Starting, changing, archiving and deleting a Claude Managed Agents session are four separately granted permissions on Claude Platform on AWS, which controls access through AWS IAM. A worker allowed to start and change sessions cannot archive or delete them unless its policy also names those operations.

| Operation | Route | IAM action |
| --- | --- | --- |
| Start | `POST /v1/sessions` | `CreateSession` |
| Modify | `POST /v1/sessions/{id}` | `UpdateSession` |
| Archive | `POST /v1/sessions/{id}/archive` | `ArchiveSession` |
| Delete | `DELETE /v1/sessions/{id}` | `DeleteSession` |